Claude Desktop on 3P does not load a `managedMcpServers` entry that skips the OAuth `resource` parameter unless it identifies exactly one sign-in server. That means `tenantId`, or one `authorizationServer`, or the `authorizationUrl` and `tokenUrl` pair, but never two of these at once. A `clientId` and a `scope` that includes an API scope are mandatory too. These conditions belong to `oauth.omitResource`, a setting for an MCP server whose identity provider rejects the parameter.